**What to read at each level of Zoom Windows SDK experience**

Someone building production bots on Zoom's Windows Meeting SDK is told to master the Windows Message Loop guide and to reference the SDK headers directly. A developer familiar with the basics studies Raw Video Capture and uses Interface Methods for lookup. A person who has never used the Zoom SDK joins a first meeting through the Authentication Pattern and turns to Common Issues on hitting problems. All three tracks open with SDK Architecture Pattern, in the learning path of the zoom-meeting-sdk-windows skill from Anthropic's knowledge-work-plugins repository.